**How much would prompt caching really save on a Claude Managed Agents session? A small example would help.**

Consider a 1-hour session on Claude Opus 5.6 with 50,000 input tokens and 15,000 output tokens. Without caching it costs $0.58 USD. If 40,000 of the input tokens are cache reads (tokens served from the prompt cache), the total drops to $0.428 USD:

- Uncached input: 10,000 × $4 / 1,000,000 = $0.04
- Cache reads: 40,000 × $4 × 0.05 / 1,000,000 = $0.008
- Output: 15,000 × $20 / 1,000,000 = $0.30
- Runtime: 1.0 hour × $0.08 = $0.08

The 0.05x multiplier is Claude Opus 5.6's cache read rate. It doesn't hold for every model, so look up your own model's cache read price. On Amazon Bedrock, AWS bills sessions and these rates don't apply.